**Q: My understanding is that the Frontify plugin for Claude is read-only, so I can search our brand library but can't add to it. Is that right?**

A: No, the Frontify plugin for Claude also adds and organizes content. Its listing in the Claude marketplace says you can upload files, sort them into folders or collections, and apply metadata to them. It also says you can route assets straight through review workflows. Several of the listed tool names match those actions, among them `frontify_create_asset`, `frontify_create_folder`, `frontify_create_collection`, `frontify_add_custom_metadata` and `frontify_create_workflow_task`. Searching guidelines, assets and templates is one part of the plugin, and uploading, sorting, applying metadata and routing for review are the others.